**`inferenceFoundryResource` and user consent (Claude Desktop)**

`inferenceFoundryResource`, the Foundry resource name, became a `consentRequired` setting in Claude Desktop v2.2553.0 (2026-09-17). When it arrives from a bootstrap URL (a remote configuration address) that the user configured themselves, the app asks for consent, as it already did for `inferenceFoundryBaseUrl` and other providers' endpoint settings. Declining quits the app. The resource name is required, so every such Foundry install prompts once after updating. No prompt appears for a bootstrap URL set by device management or covered by `trustBootstrapDelivery: true`, and MDM-delivered values were unchanged. Earlier releases apply a served value without asking.